**I'm drafting requests to Legal, Finance and Product for our EFS application. What should each message ask for?**

For the Enterprise Frontier Safeguards (EFS, in beta) application in Anthropic's Verification Portal, ask for these:

- **Legal:** the legal name and addresses; the registration country, number and date; and the majority owner, along with any record of ownership.
- **Finance:** at least one publicly available figure, plus its source. Revenue, valuation, funding raised and number of employees all count.
- **Product:** whether people outside the company use a product that you built on Claude, whether they can prompt the model, and a link to the product with a short description.

Universities and public bodies, such as government agencies, give a different set of details.